**Q: Models keep getting better every few months. How does Rocket Money plan a product like Rowan around that?**

It plans for modestly better models than today's. Aaron Dignan, Rocket Money's VP of Product & AI, said in Anthropic's Q&A that the company doesn't design only for current models. Its working assumption is that even without AGI or ASI (artificial superintelligence), models get 10-20% better over the next couple of years, and the team asks what managing money looks like in that world. That thinking informs its product bets, including Rowan, its Claude-based financial assistant. Dignan added that it seems unrealistic to him that in two or three years people will still pick up their phone and wonder what is happening with their money.